**Letting Claude install packages while analyzing files in Chat on 3P**

For Claude to install a library during advanced file analysis in Chat in Claude Desktop on third-party (3P), the sandbox where its code runs must reach the package manager's default index. Opening those hosts carries a risk: commands need no approval by default, so they could send readable data there or execute downloads. An admin lists the index hosts, which for pip are `pypi.org` and `files.pythonhosted.org`, or uses a single entry covering common package managers' sites. Either goes in `allowedEgressHosts`, and the sandbox needs Claude Desktop 2.42304.0 or later for network access.